Suppose the coordinator of a Claude Managed Agents multiagent session (beta) is named "Research lead" and may spawn copies of itself. Among the agents it can delegate to, the copy option is listed as "Research lead", so the coordinator's own name should be meaningful as a roster label. One name stays off limits for every agent on the team, and that is `self`. The roster entry that produces this listing is `{"type": "self"}`.